**The verify-every-action rule for Claude agents**

The rule of following every action with verification states that each action an agent takes should be followed by some form of verification or inspection. Its purpose is to confirm that the desired outcome was achieved. For agents built on Claude, the form of the check varies with the action: a screenshot after a click, timestamped captions after a video is generated, or a confirmation that a social media post went through. The rule puts environment inspection, Claude's observation of its results, into practice.